**Questions and answers: using Guardz data in Claude**

*Where is the Guardz plugin found?*
It is listed in the Claude marketplace at claude.com/marketplace/plugins/guardz, and the page carries an "Add to Claude" link.

*What is its purpose?*
The plugin brings clients' Guardz security data into Claude. With that live data, users can rank client security risks by priority, look into incidents and prepare updates for clients.

*Can it help decide which client to look at first?*
Its listing says so. Identifying which clients need attention is one of the stated uses, and so is spotting security risks that recur.

*Which documents does it help write?*
The listing names three: client updates, incident recaps and quarterly business reviews. It describes them as drafts that users prepare from live Guardz findings.

*How many tools does it include, and what are they called?*
Tools are the named operations that a plugin supplies. Guardz supplies nine, shown here in alphabetical order:

```
guardz_explain_incident
guardz_explain_issue
guardz_find_identities
guardz_find_tenant
guardz_list_devices
guardz_report_missing_capability
guardz_search_incidents
guardz_search_issues
guardz_search_tenants
```

*Which tool names mention incidents or issues?*
Four of the nine do. Incidents appear in `guardz_search_incidents` and `guardz_explain_incident`, and issues appear in `guardz_search_issues` and `guardz_explain_issue`. The remaining five names refer to tenants (two tools), identities, devices and reporting a missing capability.